**How to work through "AI Fluency for creative work" with your own practice**

1. **Set aside the time.** This Claude Academy course runs 5 hours across 8 lessons and has 1 quiz.

2. **Itemize what your work costs.** The Production Lens, one of the course's two analytical tools, asks you to break the baseline costs of making your work, called Production Constraints, into Time, Effort, and Resources. It then adds Technological Complexity, which is the way technology acts on those three constraints.

3. **Describe your practice and turn it into standards.** This is the inner loop, formed by the AI Fluency competencies of Description and Discernment. Articulate what you do, how you do it, and how you work. Use the result to write explicit standards that you can evaluate work against.

4. **Study the illustrator demonstration.** In the part called "Putting it all together", the course assembles its whole analytical flow around a single illustrator's work and workflows. The sequence moves from articulating the practice, to analyzing the work with the Creative Value Lens and the Production Lens, to applying Delegation and Diligence, the remaining two competencies.

5. **Run the same flow on your own pieces, one at a time.** The demonstration lands at different outcomes for different pieces of work, so a single verdict for everything you make is not the expected result. The flow runs from an articulated practice to documented decisions, so record what you decide for each piece.

6. **Take the quiz.** The completion badge is earned by completing the course quiz at the end.